**curl one-liner for an agent's versions?**

*Just need something I can paste. Claude API directly, no cloud provider.*

Set `AGENT_ID` to the agent's ID and `ANTHROPIC_API_KEY` to your API key, then call List Agent Versions, the beta Managed Agents endpoint of the Claude API:

```bash
curl https://api.anthropic.com/v1/agents/$AGENT_ID/versions \
    -H 'anthropic-version: 2026-10-21' \
    -H 'anthropic-beta: managed-agents-2026-04-01' \
    -H "Authorization: Bearer $ANTHROPIC_API_KEY"
```

The key travels as a bearer token in the `Authorization` header. With no `limit` parameter in the URL, the page holds at most 20 versions. A successful call returns status 200 and a JSON object with `data` and `next_page`.